# Case study: "plan" and "edit" modes in a coding assistant on Claude Opus 5.5

Consider a coding assistant built on the Claude API with Claude Opus 5.5 and thinking on. Its first design handles a switch from planning to editing in three ways: it swaps the tool list, rewrites a "mode:" line in the system prompt, and sets a different top-level `effort`. Prompt caching matches on the prefix, rendered as `tools`, `system`, `messages`, so all three cause misses.

**The tool swap** is the most expensive. Tools sit at position 0, and any addition, removal or reordering wipes the whole cache. The revised assistant sends one fixed tool set in both modes, sorted by name. It also stays on one model, since a cache belongs to the model that wrote it.

**The mode line** changes bytes ahead of the entire history. The system prompt is now frozen. The mode can be tracked through a tool that Claude calls to record the transition, or delivered as message content. This assistant chooses content, sent as a `role: "system"` message after the history; a model without that feature, such as Claude Sonnet 5, would receive it as user-message text.

**The effort change** at top level invalidates the messages cache. The beta `mid-conversation-output-config-2026-07-01`, where the platform offers it, provides an empty system message that carries the setting for later turns.

```json
"messages": [
  ...history,
  {"role": "user", "content": "The plan looks good. Make the changes."},
  {"role": "system", "content": "Edit mode is now active."},
  {"role": "system", "content": [], "output_config": {"effort": ...}}
]
```

Since these two system messages are neighbors, both follow the placement rules: after a user message, and either at the end or followed by an assistant turn. Had the effort message followed a turn holding only `tool_result` blocks, it would have taken hold at the next user turn with new input.